Three sticky notes hang on the monitor of a developer building a veterinary clinic's scheduling agent: "answer it when it asks for open slots", "see what happened overnight" and "watch it live". With Claude Managed Agents in the Anthropic Python SDK, all three map to methods on `client.beta.sessions.events`, which works with a session's events. Use `.send(...)` to post the client's own events, such as tool results and confirmations. Use `.list(...)` to fetch events when polling. Use `.stream(...)` as a context manager to follow events live.

```python
client.beta.sessions.events.send(
    session_id=session.id,
    events=[{
        "type": "user.custom_tool_result",
        "custom_tool_use_id": "sevt_abc123",
        "content": [{"type": "text", "text": "Tuesday 10:30 is free."}],
    }],
)

events = client.beta.sessions.events.list(session_id=session.id)

with client.beta.sessions.events.stream(session_id=session.id) as stream:
    for event in stream:
        print(event.type)
```

A stream can fail, or end with no error before the turn is over, so a live watcher should reconnect until it reads the status that ends the turn.